**Q: When I review something an AI wrote, I mostly check that it's correct. Does the AI Fluency framework give other criteria for judging the finished result?**

Yes. Judging the finished result is called Product Discernment in the AI Fluency framework, which Claude Academy teaches in its AI Fluency Framework Foundations course. Product Discernment evaluates the quality of an AI's actual outputs on four criteria: accuracy, appropriateness, coherence and relevance. The correctness check you already do matches accuracy, so the three to add are whether the output is appropriate, whether it is coherent and whether it is relevant. This type of Discernment concentrates on the output itself. The AI's reasoning falls under Process Discernment, and its behavior in the interaction falls under Performance Discernment.